A marketing director asks Tomás, the company's Claude administrator, when a pricing calculator built in a Claude chat first became visible to the public. Tomás has been scrolling through old team messages to guess the date.

The answer sits in the Compliance API activity feed, served by GET `/v1/compliance/activities`. The `claude_artifact_published` activity records that a new version of an artifact was published. For an artifact created in a chat, publishing is the action that made it publicly viewable, so this is the activity to look for.

```
GET /v1/compliance/activities?activity_types[]=claude_artifact_published
```

Tomás finds the calculator by its `claude_published_artifact_id`, then reads `created_at` and `actor` for the time and the publisher. This reading applies to chat-created artifacts only. For an artifact created outside a chat, the same activity is recorded on saves, including saves of private artifacts.